`messages[-N:]`, along with keep-last and window-size logic, is the typical code behind `rolling_truncation`, a break of the Claude API's preserved-thinking check that history before a replayed `thinking` block is unchanged. A second Python pattern pairs a summary with a verbatim tail:

```python
summarize(messages[:-k])   # older turns
messages[-k:]              # newest turns, resent
```

That pairing leads to `tail_kept` or `compaction_summary`. The `tail_kept` label also covers keep-first truncation and a summary that the conversation record can't see.